**Which tool calls can't be answered with "still running"?**

A running result tells Claude that an async tool call is still in progress, but one group of `tool_use` blocks can't receive it: those produced by Claude's own code through programmatic tool calling. They aren't allowed to be async, so the reply must be final. A late result for some other call is still welcome in the same message. To spot these calls in a Claude Messages API response, see whether code execution is named in the block's `caller` field.